**I'm putting together music for a party this weekend and I heard Claude can pull things from Spotify. Can I just ask it for songs and then play them?**

Yes. The Spotify plugin in the Claude marketplace on claude.com lets a user ask for songs, artists, albums or playlists and then play them in Spotify. A party is one of the three occasions that the plugin's listing gives as examples, along with a run and a study session. In the listing's words, "Just ask and Spotify will drop the right songs, artists, or playlists into your conversation." The request is made in Claude and the matches appear in that conversation, while the playback itself takes place in Spotify.